The campaign-plan skill (`/campaign-plan`) in Anthropic's marketing plugin tells Claude to present the full campaign brief with clear headings and formatting. After the brief, Claude is to ask:

"Would you like me to:
- Dive deeper into any section?
- Draft specific content pieces from the calendar?
- Create a competitive analysis to inform the messaging?
- Adjust the plan for a different budget or timeline?"